**Decision guide: diagnosing Zoom Video SDK join and token failures**

Android, iOS, macOS and Unity clients share one backend token contract and one validation sequence under the Video SDK Token Contract Test Spec. That document is a reference file of the video-sdk skill in the partner-built Zoom plugin, found in Anthropic's knowledge-work-plugins GitHub repository. It lists three failure patterns, each with its own check. Two are identified by which platforms are affected and one by timing.

**Does `join failed/auth` appear on one platform only?**
Compare two things between the failing platform and the working ones: claim payload handling and SDK version differences. The claim payload is the set of statements carried inside the token. This diagnostic is given for the single-platform case specifically.

**Does `token expired` appear immediately?**
Look at server clock drift, meaning a server clock that has moved away from the correct time, and at the TTL config, the setting for how long a token lives.

**Do native clients join while Unity does not?**
The spec labels this pattern `works native, fails Unity`. Validate that the wrapper supports the same join and token expectation for the version in use.

| Symptom | Condition | What to check |
| --- | --- | --- |
| `join failed/auth` | One platform only | Claim payload handling, SDK version differences |
| `token expired` | Immediately | Server clock drift, TTL config |
| `works native, fails Unity` | Unity fails, native succeeds | Wrapper support for the same join/token expectation for this version |

Version matters in both platform-specific rows, whereas the immediate-expiry row points to the clock and the TTL setting.